**Q: Any volume numbers for Morgan Stanley's Claude agent in finance?**

One figure was published: 18,000 breaks in the first month the agent was used. Anthropic's December 18, 2026 article on Morgan Stanley reported that the agent, which the firm built with Anthropic on Claude Sonnet 4.6, processed those 18,000 breaks across multiple systems to investigate and identify their causes. A break is a difference between financial records, the kind of mismatch that finance staff known as controllers trace when Morgan Stanley closes its books each month. The number counts breaks processed in that first month of use.